Which browser Claude uses by default in Claude Cowork depends on whether the user already has Claude in Chrome in use. Existing users of that extension find it still working and still their default, and everyone else gets the built-in browser. Either group can change the choice whenever they like under Settings → Cowork → Preferred browser.